**Supporting a time display across several Claude models**

An application that reports elapsed time to more than one Claude model needs two code paths. The default path sends the reading as its own new message. The fallback path attaches the reading to the end of the latest user message and leaves previous readings untouched. Which path runs depends on one capability: whether the model accepts a mid-conversation system message. If it does, that message carries the clock, and if it doesn't, the in-message form does.